**How do I check which outside services a Claude plugin hooks into, and whether they're set up?**

Open the plugin from your plugins list at claude.ai/customize/plugins/yours and look under **Connectors**. Connectors are how a plugin reaches an external tool or data source, and each one can show a state such as these:

- **Connected**: it's already connected on your account, and you have nothing left to do.
- **Not connected** or **Not added**: either you haven't connected it or it isn't on your account yet. Add or connect it right there on the plugin's page.

If you're on a Team or Enterprise plan and can't add the connector, an Owner has to add it for the organization before you connect it with your own account.